Spotting a bad metric before it ships, hearing that a line sounds wrong, and noticing messaging that has drifted from what the product actually does are all matters of judgment. "What's hard now is judgment," said Zapier's Head of Product Marketing in a customer Q&A with Anthropic. When concepting homepages, his method is to review a draft, supply directional edits, and have Claude Cowork regenerate it. That account came from Joe Stych, who was asked how he thinks about trusting Cowork's output.